Finding the right people and companies through rich search and buyer signals, getting verified emails, phone numbers and social profiles, and enriching accounts are the capabilities that one Claude marketplace listing claims for its plugin. That plugin is RocketReach, which brings these functions to Claude Code and Cowork through a one-click MCP server integration.